Before expecting audit records of `POST /v1/messages` or `POST /v1/files` calls on Claude Models on Google Cloud (Anthropic managed), a team has to turn on the log type that covers them. The service offers two audit log types, one being Admin Activity. Routes for Messages, files, skills, models and message batches fall under the other, which applies to any route unless stated otherwise and is called Data Access.